An evening of work goes into a complete response to an RFP (request for proposal), and that evening is gone for nothing when a mandatory qualification can't be met. Writing the whole response and only then mentioning an insurance requirement is the mistake to avoid. Claude should test the required qualifications first and raise any disqualifier with the owner ahead of drafting. This go/no-go step and the reasoning for it are set out in the gotchas file of the proposal-builder skill, part of Anthropic's Small Business plugin.